Priya wrote a game-style application with its own main loop and added Zoom video to it. Her event handlers never run, while a colleague's ordinary windowed app works fine with the same library.

The difference is the message pump. The Zoom Video SDK for Windows sends its callbacks through Windows messages, and the Zoom plugin's video-sdk/windows skill gives this fix for the main loop:

```cpp
while (running) {
    MSG msg;
    while (PeekMessage(&msg, NULL, 0, 0, PM_REMOVE)) {
        TranslateMessage(&msg);
        DispatchMessage(&msg);
    }

    // Your application logic
    Sleep(10);
}
```

This is needed in console applications, which have no automatic pump, in custom main loops like Priya's, and in applications that don't use standard WinMain/WndProc. Her colleague's app works because GUI applications using WinMain with a standard message loop already have one.